**Q: My agent found a bug in an MCP reference server and wrote up a very long report. Can I paste it as an issue if I note that AI wrote it?**

Not in that form. Model Context Protocol (MCP) repositories prohibit overly verbose AI-generated issues that have not been edited by a human, and the project treats them as spam. Adding a note that AI wrote the report does not change this, because the prohibition holds whether or not AI use is disclosed. Opening such an issue can result in a ban from the `modelcontextprotocol` organization and its community spaces, up to a permanent one. Edit the report yourself, cut it down to what matters, and disclose the AI assistance and its extent.